Between an opening check that Step 3 has finished and a closing update of the protocol and intervention metadata, four pieces of work happen in turn: calculating the sample size, reading the protocol template (from metadata) and shared guidance, synthesizing content for protocol Sections 8-11, and writing the output files. The sample size calculation therefore comes before the template is read or any new content is drafted. This is the order of Step 4, "Clinical Protocol Operations and Statistics", in the clinical-trial-protocol skill of Anthropic's anthropics/healthcare repository.